A grant writer named Amara wants a cause-and-effect diagram of her housing program, and she worries it will come out in boilerplate language that doesn't match the wording her organization already uses with funders.

When Claude draws a theory of change in chat, meaning the chain of boxes and arrows from inputs to impact, Amara can supply optional context. If she pastes a formal logic model or a paragraph from a grant narrative into the conversation, Claude builds the chain from her framing instead of a generic one. Nothing has to be uploaded, and this material isn't required.

She has a trade-off to weigh. Starting vague, with just a sentence or two about the program, often surfaces assumptions she didn't realize she was making. Pasting the narrative fits when matching her existing framing matters most.